**Q: I've got my client ID and redirect URL in env vars, but I'm not sure where to send the user or what to put in the query string. What does the Zoom plugin's example do?**

The OAuth state example in the Zoom plugin for Claude (partner-built, in anthropics/knowledge-work-plugins) builds the authorization URL from `https://zoom.us/oauth/authorize` and sets four query parameters: `response_type`, `client_id`, `redirect_uri` and `state`.

```javascript
const authURL = new URL('https://zoom.us/oauth/authorize');
authURL.searchParams.set('response_type', 'code');
authURL.searchParams.set('client_id', process.env.ZOOM_CLIENT_ID);
authURL.searchParams.set('redirect_uri', process.env.ZOOM_REDIRECT_URL);
authURL.searchParams.set('state', state); // Include state

res.redirect(authURL.toString());
```

Here `state` is the random value that guards against Cross-Site Request Forgery (CSRF), generated and saved in the session earlier in the `/auth` route. The client ID comes from `ZOOM_CLIENT_ID` and the redirect address from `ZOOM_REDIRECT_URL`. The last line sends the user to Zoom.